To have commits from a Claude Code self-hosted environment carry the same author identity as Anthropic-hosted sessions, the name `Claude` with the email `noreply@anthropic.com`, you can let the runner write global git config at startup instead of setting it yourself. Sessions still need a way to push, and this option leaves push credentials to you, supplied through the image. Turn it on by setting `SELF_HOSTED_RUNNER_CONFIGURE_GIT=1` or by starting the runner with `--configure-git`. Self-hosted environments, which run cloud sessions on runners you deploy, are a public beta for Team and Enterprise plans.